For people doing non-technical knowledge work who want Claude to carry out tasks on its own, Anthropic offers a product built on two abilities: Claude gets access to the user's local files, and it can complete tasks autonomously. These agentic capabilities come under the name Claude Cowork, often shortened to Cowork.